Message accumulation and error handling are capabilities built into the Anthropic SDK, and the first best practice for recovering from Claude Messages API streaming errors is to rely on them. In the Python SDK, for example, `get_final_message()` streams internally and returns the complete `Message` object:

```python
client = anthropic.Anthropic()

with client.messages.stream(
    max_tokens=1024,
    messages=[{"role": "user", "content": "Hello"}],
    model="claude-opus-5-6",
) as stream:
    message = stream.get_final_message()
```

The result is identical to what `client.messages.create()` returns.